Ingrid, a bookkeeper, sends slow requests to her coding assistant by chat and wants some sign that work is under way. She also asks whether the bot could fix a typo in a message she wrote.

The Telegram plugin for Claude Code shows activity automatically: an inbound message triggers a typing indicator, and Telegram displays "botname is typing…" while the assistant works on a response.

Besides `reply`, which sends messages, the plugin exposes two tools. `react` adds an emoji reaction to a message by its ID, and accepts only Telegram's fixed whitelist, which includes 👍 👎 ❤ 🔥 👀. `edit_message` edits a message the bot previously sent, which is useful for progress updates that go from "working…" to the result. It works only on the bot's own messages, so Ingrid's typo is beyond its reach.